**Planning a find-and-replace across a Go repo for Anthropic's SDK 2.0.0. What pattern should I target?** We import the root package and `option`, and the goal is Claude API version `2026-10-21`.

**Answer:** Target the prefix `github.com/anthropics/anthropic-sdk-go` and make every import start with `github.com/anthropics/anthropic-sdk-go/v2`. A new major version of a Go module has a new import path, which affects subpackages as well as the root:

```text
github.com/anthropics/anthropic-sdk-go        -> github.com/anthropics/anthropic-sdk-go/v2
github.com/anthropics/anthropic-sdk-go/option -> github.com/anthropics/anthropic-sdk-go/v2/option
```

With all the imports rewritten, fetch the module:

```bash
go get github.com/anthropics/anthropic-sdk-go/v2
```

Version 2.0.0 is the first Go SDK release that sends `2026-10-21`. Code calling a model numbered 4.6 or lower on Amazon Bedrock stays on its current SDK version.